**Refusing completion from a shell script**

A shell script that decides a Claude Code task is not finished needs to do two things: prevent the completed status and explain the reason to the model. Printing the explanation on stderr covers the second, because Claude Code feeds that text back to the model. The first depends on the exit status. In a `TaskCompleted` hook, the status that leaves the task unmarked and delivers the stderr feedback is exit code 2.